A newly hired estimator asks his supervisor at which points he will be asked to sign off as a customer request moves toward a finished price. In the claude-for-manufacturing plugin, Chain 1 takes an RFQ to a quote, and its intake form contract lists four gates along the way.

Gate 1, at step 4, is sending the open questions to the customer. Gate 2, at step 5, is the estimator confirming bid or no-bid. Gate 3, at step 8, confirms the design, the tolerance reading and the operation list. Gate 4, at step 11, releases the quote.

The form shows where a paused inquiry stands. In the contract's worked example, nothing has been passed yet:

```yaml
paused_at_step: 4
waiting_on: "estimator: Gate 1, send the open questions"
gates_passed: []
```